**Q: I'm an account manager, so the creative stuff isn't my world. Does TRY use Claude for client service and pitching as well?**

It does. At TRY, Norway's largest communications group, Claude Enterprise supports project management and client service in four ways listed in Anthropic's case study: meeting summaries and action item tracking, extracting key insights from complex client documents, translating technical information into clear client communications, and automating routine client communications. For proposals and new business, TRY uses Claude for proposal writing assistance, for optimizing responses to RFPs (requests for proposals), for competitive differentiation strategy, and for budget justification and presentation.